**Exercises with solutions: configuring a Claude browser driver**

These problems use the browser toolset, in beta in the Anthropic Python and TypeScript SDKs. `MyBrowser` stands for your driver, the class that operates the browser, and `backend` is its first constructor argument. Members are the actions Claude can call.

**1. Switch off `navigate` in both languages.**

```python
browser = MyBrowser(backend, configs={"navigate": {"enabled": False}})
```

```typescript
const browser = new MyBrowser(backend, {
  configs: { navigate: { enabled: false } }
});
```

Keys are member names, and each value carries an `enabled` boolean. TypeScript puts `configs` inside the options object. Members that keep their current setting are left out.

**2. Claude calls `navigate` on that instance. Does driver code run?**

No. A call to a disabled member is refused by the SDK first.

**3. You enable `read_console`, but `MyBrowser` has no such method. What happens?**

That is a configuration error. The exception is a class that overrides `execute`, where enabling the member is not an error.

**4. Write a TypeScript override that logs the call ID.**

```typescript
import type { BetaToolsetCallContext } from "@anthropic-ai/sdk/helpers/beta/toolsets";
import type {
  BetaBrowserMemberInput,
  BetaBrowserMemberName
} from "@anthropic-ai/sdk/resources/beta";

class LoggedBrowser extends MyBrowser {
  protected override async execute(
    ctx: BetaToolsetCallContext,
    name: BetaBrowserMemberName,
    input: BetaBrowserMemberInput
  ) {
    const result = await super.execute(ctx, name, input);
    console.log(ctx.toolUse?.id ?? "-", name);
    return result;
  }
}
```

Because `execute` is overridden, the SDK counts all members as implemented. Disable the ones `MyBrowser` cannot serve in `configs` first.

**5. Your override decides that one particular call must not proceed. How does it say so?**

It uses `ToolError`: throw it in TypeScript, raise it in Python.